Store managers at a retail chain open a sales dashboard that an analyst shared in Claude, and each is asked to connect the data source. None of them has that connector, so the analyst has resorted to sending screenshots.

The prompt appears because Live sharing is off. Live sharing is a Claude Data beta feature, and its setting controls whether a dashboard can show results from the connection of the editor who shared it to people in the organization who don't have that connector. When it is off, people who open a dashboard are asked to connect the data source themselves.

An Owner can turn it on in Organization settings > Artifacts, under Data in Templates; the setting is hidden when Data is off. Live sharing is on by default on Team plans and off by default on Enterprise plans.